# Review checklist for a server on MCP TypeScript SDK v2

This checklist draws on the SDK v2 guide in the mcp-builder skill of Anthropic's anthropics/skills repository. It suits a code review of a Model Context Protocol (MCP) server written against `@modelcontextprotocol/server`.

**Patterns the guide prohibits in a v2 server**

- [ ] No import path starts with `@modelcontextprotocol/sdk/`, the v1 package.
- [ ] No raw-shape schema remains, meaning a plain object like `{ q: z.string() }` where `z.object({ q: z.string() })` belongs.
- [ ] Neither Zod 3 nor `zod/v3` is used.
- [ ] No `StreamableHTTPServerTransport` instance is wired up by hand.
- [ ] The factory, the `createServer()` function that builds the server, does not hand back a shared `McpServer` that was created at module scope and is reused across HTTP requests.

**Names left over from v1**

- [ ] Handlers read `ctx.mcpReq.signal` in place of `extra.signal`.
- [ ] Handlers read `ctx.http?.authInfo` in place of `extra.authInfo`.
- [ ] `ProtocolError` has replaced `McpError`, and `ProtocolErrorCode` has replaced `ErrorCode`.

**Zod version**

- [ ] package.json holds `zod` at `^4.2.0` or later. A successful start under `tsx` does not settle this item, since `tsx` skips type-checking. Zod 4.0–4.1 schemas fail to type-check in `registerTool`; when the server runs regardless, the SDK logs a fallback warning, and with Zod earlier than 4.1.13 the advertised schemas lose their `.describe()` text.

**Naming**

- [ ] The package name and the server name both follow `{service}-mcp-server`.
- [ ] The name is lowercase, uses hyphens and carries no version number, as in `github-mcp-server` or `jira-mcp-server`.